# Readiness checklist before turning on Enterprise Frontier Safeguards storage

Work through these checks if you plan to keep a workspace's data in your own Amazon S3 or Google Cloud Storage bucket instead of Anthropic-managed storage. That arrangement is called customer-owned storage and belongs to Enterprise Frontier Safeguards (EFS).

1. **Confirm the terms.** EFS is in beta, and its availability rests on your agreement with Anthropic, such as the Internal use only terms, the Commercial Terms of Service, and the Service Specific Terms.

2. **Identify your platform.** The setup path depends on it.
   - On Claude Platform on AWS or Claude Models on Google Cloud (Anthropic managed), you turn EFS on for a workspace, and you pick that workspace's storage and key during setup.
   - On Claude Platform, you create the bucket, its key, and its roles, then connect them in the Claude Console. The Admin API can register, activate, and attach the bucket instead.

3. **Arrange Claude Console access, even for automation.** A Claude Platform team using the Admin API still has to get the setup file from the Claude Console.

4. **On Claude Platform on AWS, know where prompts and responses will live.** Anthropic deletes them promptly after the relevant response has been generated and they are written to your bucket.

5. **Tell whoever owns the cloud bill.** Anthropic adds no charge for customer-owned storage. Your provider does charge for storage, reads, writes, key operations, and any network transfer that applies.